# Worked example: reading an MCP prompt list

A client speaking Model Context Protocol (MCP) version 2026-07-28 has sent a `prompts/list` request with the id `"list-prompts-example"`. The server replies:

```json
{
  "jsonrpc": "2.0",
  "id": "list-prompts-example",
  "result": {
    "resultType": "complete",
    "prompts": [
      {
        "name": "code_review",
        "title": "Request Code Review",
        "description": "Asks the LLM to analyze code quality and suggest improvements",
        "arguments": [
          {
            "name": "code",
            "description": "The code to review",
            "required": true
          }
        ],
        "icons": [
          {
            "src": "https://example.com/review-icon.svg",
            "mimeType": "image/svg+xml",
            "sizes": ["any"]
          }
        ]
      }
    ],
    "nextCursor": "next-page-cursor",
    "ttlMs": 600000,
    "cacheScope": "public"
  }
}
```

**What kind of message is this?** It is a `ListPromptsResultResponse`, the type for a successful server reply to `prompts/list`. Its three fields are all visible at the top level: `jsonrpc` with the value `"2.0"`, `id` (a `RequestId`), and `result` (a `ListPromptsResult`).

**What does the server offer?** One prompt appears, `code_review`, which takes a single required argument named `code` and carries one SVG icon.

**Is that the whole list?** Possibly not. The result includes `nextCursor`, the token for the pagination position just past the last item returned. When a server includes it, further results may exist. The token is opaque, so the client should read no meaning into the text `"next-page-cursor"`.

**How long can the client keep this answer?** The `ttlMs` field is the server's hint, in milliseconds, about how long the client MAY cache the response before it fetches again, much like max-age in HTTP Cache-Control. Here 600000 milliseconds comes to ten minutes.